**Is there anything for Claude that helps with SumUp payments?**

Yes. The Claude plugin marketplace on claude.com lists a plugin called SumUp, described as "Skills for SumUp payment integrations across terminal and online checkout flows." Its purpose is to help you add SumUp payment processing to your own apps, and it does that through guided implementation. The scope covers two kinds of flow. One is the terminal flow, which includes in-person payments with card readers. The other is the online checkout flow, such as a checkout added to an e-commerce site. You work with the SumUp plugin by asking Claude to help you build a SumUp integration.